**Am I right that high school ELA lessons from Anthropic's `k12-lesson-plan-creation` skill open with students writing alone instead of talking?**

That's correct. In the grades 9–12 band, titled "Rhetorical Sophistication and Sustained Argument," the Launch is a precise, genuinely arguable question, and students write on it independently with no discussion yet. The full typical arc, scaled to the teacher's request, is Launch → Close Reading → Academic Discussion → Craft & Language → Writing Task → Formative Check. The opening writing returns in the final phase. During the Formative Check, students assess their own opening argument and consider what evidence they would add or revise.